Anthropic's release workflow signs three artifacts of the MCP tunnel for Claude Enterprise: the Helm chart, the `tunnel-gateway` image (the proxy), and the `tunnel-client` image. The deployment tools leave these signatures unchecked, whether you use Helm, Argo CD, or Docker. Run the check yourself with cosign 3 or later, and repeat it before each install and each upgrade.